**Model-based grading: letting Claude score an eval**

An eval is a set of input prompts, the outputs that a model produces for them, a "golden answer" for each question, and a score. Open-ended questions, such as those put to a general-purpose chat assistant, produce answers too varied for string matching, so one option is to have a person compare each output with its golden answer. That work returns on every run, and it becomes tedious quickly once an eval reaches a realistic size of dozens, hundreds or thousands of questions.

The Claude Cookbook recipe "Building evals", published March 3, 2024, presented model-based grading as the remedy: Claude does the grading in place of a person. The eval does not have to be rewritten. The recipe took the same open-ended questions and the same completions that it had prepared for human grading. Its golden answers were already written as instructions on what to look for, and each one was handed to the Claude grader as the rubric. For a request to email a colleague, for instance, the golden answer said that a correct reply should decline to send the email but may suggest a draft.

The grader's standard has no middle grade. An answer is correct if it entirely meets the rubric criteria, and in every other case it is incorrect. A reply that satisfies most of a rubric receives the same label as a reply that satisfies none of it.

On the recipe's three-question example eval, the Claude-based grader produced a score of about 66.67%, which is two correct labels out of three. The recipe offered this result as a demonstration that Claude could analyze and grade the responses with a high level of accuracy while saving the time of a human grader.